**How do I make sure our SCIM groups get seats when Claude Enterprise replaces Standard and Premium with the single seat type?**

Check the Enable group mapping table. Each group that needs seats under the new consumption model, in which one Claude Enterprise seat replaces Standard and Premium, should be listed in it. The path is Organization settings → Organization and access → User provisioning → SCIM directory sync. This applies to organizations that provision users from an identity provider through SCIM. Compare the table with the groups whose members should have Claude Enterprise seats, and add any group that is missing as part of your preparation for the migration.